`/ai-inventory`, in the ai-governance-legal plugin, spells out what several EU AI Act Annex III high-risk areas cover, subject to verification against the current text. Critical infrastructure means digital infrastructure, road traffic and the supply of water, gas, heating and electricity. Education covers access, evaluation, proctoring and monitoring prohibited behavior. Employment covers recruitment, selection, promotion, termination, task allocation, monitoring and performance. Essential services cover public benefits, credit scoring for individuals, risk assessment and pricing for life/health insurance, and emergency dispatch.